**I put `AssumeConsole` in the same statement as our inference actions, with a workspace ARN as the resource. Is that the right place for it?**

It needs a statement with `Resource: "*"`. On Claude Platform on AWS, `aws-external-anthropic:AssumeConsole` doesn't bind to a workspace ARN, and it doesn't map to an API route either.

What it authorizes is opening the Claude Console for the principal's Claude Platform on AWS organization through the AWS Console federation flow. The person signs in from the Claude Platform on AWS service page in the AWS Console.

Before widening the resource, check who receives the policy. A Claude Console session covers the whole organization, and some of its pages bypass IAM action checks. Grant `AssumeConsole` only to principals who may see and act on the whole organization.